Does shipping a Claude-based product to outsiders disqualify a company from applying for Enterprise Frontier Safeguards (EFS), Anthropic's beta program? It does not, and the company can still submit an application. What needs sorting out is how those outside users interact with the model. When they write prompts to it and receive open-ended responses in return, the product counts as a promptable offering.